# Questions and Answers on Argument Testing for Slash Commands

**Where does this advice come from?**
It is Level 4, argument testing, in testing-strategies.md. That file belongs to the command-development skill of plugin-dev, a plugin in Anthropic's claude-plugins-official GitHub repository, and it concerns Claude Code slash commands.

**What does Level 4 verify?**
Four things: that positional arguments (`$1`, `$2` and so on) work, that the `$ARGUMENTS` placeholder captures all arguments, that a command copes gracefully when arguments are missing, and that it detects invalid ones.

**Which inputs should be tried?**
The guide's test matrix lists six.

| Test Case | Command | Expected Result |
|---|---|---|
| No args | `/cmd` | Graceful handling or useful message |
| One arg | `/cmd arg1` | $1 substituted correctly |
| Two args | `/cmd arg1 arg2` | $1 and $2 substituted |
| Extra args | `/cmd a b c d` | All captured or extras ignored appropriately |
| Special chars | `/cmd "arg with spaces"` | Quotes handled correctly |
| Empty arg | `/cmd ""` | Empty string handled |

**Does the example script run these tests?**
No. The script test-command-arguments.sh takes a command name and only prints instructions, without invoking the slash command. Its second case looks like this:

```bash
echo "Test 2: Single argument"
echo "  Command: /$COMMAND test-value"
echo "  Expected: 'test-value' appears in output"
echo "  Manual test required"
```

**Does the script cover the whole matrix?**
It prints four cases, where the matrix has six. They are no arguments, a single argument, multiple arguments (`arg1 arg2 arg3`) and special characters (a quoted value with spaces). All four end with "Manual test required". The empty-argument case appears only in the matrix.